**I'm new to this. How do I get live captions going in a Zoom Video SDK web session, and where does the caption text show up?**

Use `LiveTranscriptionClient`, the transcription feature client of the Zoom Video SDK for Web. Calling `startLiveTranscription()` begins transcription and `stopLiveTranscription()` ends it. Captions are switched on or off with `enableReceivingCaption(enable)`, and `setSpokenLanguage(language)` sets the spoken language. Received captions come through the `caption-message` event as a `LiveTranscriptionMessage`. Two more events track state: `caption-status` carries a payload shaped `{autoCaption, lang?, ...}`, and `caption-enable` carries a `boolean` when captions are enabled or disabled.